An online chess school runs a move-explanation service that talks to both its own servers and Anthropic. The developer lists all of those addresses on one stored secret for Claude, and the save is rejected:

```text
allowed_hosts: includes a host that no credential may reach
```

The secret is a Bundle credential in the Claude Tag API (beta, open to Claude Enterprise organizations only), and `allowed_hosts` is its list of hosts. Certain hosts are out of reach for every credential, Anthropic's own among them. A request that covers one fails with status `400` and the code `credential_host_not_allowed`.

The same check applies to the token endpoint, in which case the message begins with `auth.token_endpoint` in place of `allowed_hosts`. For the chess school, the repair is to drop the Anthropic host from the request, keep its own servers, and send it again.